Rafael handles marketing for a vendor whose add-on for the Model Context Protocol has "mcp" in its identifier. He has drafted a banner calling the product "MCP-endorsed" and reasons that the identifier already entitles the company to the name.

The trademark policy in SEP-2133, the MCP extensions proposal created 2025-01-21, says otherwise. Using MCP trademarks in an extension identifier, the `{vendor-prefix}/{extension-name}` string that names an extension, grants no trademark rights. Third parties may not use "MCP", "Model Context Protocol" or confusingly similar marks in ways that imply endorsement or affiliation. Rafael's banner implies endorsement, so that wording has to go.

The policy also says that MCP makes no judgment about the trademark validity of terms used in extensions, so a term's appearance in an extension says nothing about its validity as a mark. SEP-2133 is a historical record of the accepted design.